`How Claude participates` is the per-channel choice for quieting Claude Tag, Claude working in a team's Slack. It can be changed three ways. Anyone in the channel can tell Claude Tag there. A channel member who belongs to the Claude organization can use the channel's Configure page. An Owner, or on Enterprise a Claude Tag admin (a member whose custom role has the `Claude Tag Admin` permission), can use the channel's page in Organization settings. The change applies to everyone's threads in that channel. Setting `Channel member edits` to `Block` closes the first two routes for members.